As AI-generated content becomes common, signals about its origin give people useful context about what they read and see. Anthropic is working to put machine-readable marks into Claude-generated content for that reason, and also to meet its legal obligations. The framework behind this work is the Code of Practice on Transparency of AI-Generated Content under Article 50(2) of the EU AI Act. Anthropic signed that Code in two capacities: as a generative AI model provider and as a generative AI system provider.